**Inclusion proofs and unpublished checkpoints**

An inclusion proof ties an event's position to a checkpoint, the signed statement that commits to all entries so far in the Access Transparency transparency log (beta). If you request one immediately after being served an event, the response can be `404`, because the checkpoint covering that position has not been published yet. One follows shortly, so pause briefly and send the request again. Escalation is warranted only when a day has passed and the proof still cannot be fetched.